The owner of a print shop wants two new buttons in the shop's Windows order program: one to see a job ticket before printing it, and one to rearrange the ticket's layout without calling the developer. Kenji, who wrote the program in WinForms with DevExpress, needs to know which classes do each.

The devexpress-reports-winforms skill in the Dx Reporting plugin, listed in the Claude marketplace, is for integrating DevExpress Reports into WinForms applications. It pairs each task with a class. `ReportPrintTool` shows a report viewer/print preview, which is the first button. `ReportDesignTool` opens the built-in End-User Report Designer, the layout editor meant for the application's users, which is the second. Kenji can bring the skill into Claude with the "Add to Claude" link at claude.com/marketplace/plugins/dx-reporting.